**Seeing `organization_url_fetch_disabled` mentioned by a teammate. When did the PHP SDK learn about it?**

The `organization_url_fetch_disabled` error code was added in version 1.17.0 of the Anthropic PHP SDK (anthropic-sdk-php), which came out on 2026-12-03. That was a small release with one other feature: an analytics list of projects in the new projects experience, offered in beta. If your error handling should recognize `organization_url_fetch_disabled`, or you want that beta analytics list of projects, run 1.17.0 or a later version of the PHP library.